**Roughly 12, 24 or 48 credits per reference edit**

About 12, 24 and 48 credits buy one nano-banana-2 edit at 1K, 2K and 4K respectively, going by the cost ladder in the quickdesign plugin's UGC video pipeline. The cheapest tier is not the default, since the pipeline says a 1K image gives Seedance 2.0 no headroom to produce clean 1080p video. When a specific product appears and its label, texture or detail counts, Claude uses `--resolution 4K`. For selfie, lifestyle and talking-head content, the pipeline's resolution rule settles on `--resolution 2K`.